**Briefing: the Eedi plugin in the Claude marketplace**

**What it is.** Eedi has a listing among the plugins in the Claude marketplace, at https://claude.com/marketplace/plugins/eedi. A plugin in this marketplace is something a user adds to Claude, and the Eedi page offers an "Add to Claude" link for that purpose. Its tagline reads "Access Eedi's high quality math questions."

**What kind of questions it offers.** The term used on the listing is Diagnostic Questions. These are math questions that, by the listing's account, go beyond a right or wrong result in order to reveal student thinking and deepen insights. That statement, like the words "high quality" in the tagline, is how the listing itself describes Eedi's material.

**Which tools it provides.** Under the heading "Tools," the listing shows two entries:

- `search_questions`
- `get_questions`

These two identifiers make up the full tool list on the page. Each is written in lowercase with an underscore, and each ends in the word "questions."

**How the parts relate.** The tagline, the description and the tool names all center on questions. The tagline states that the plugin gives access to Eedi's math questions, the description says that those Diagnostic Questions are meant to show how students think and not only whether they answered correctly, and `search_questions` and `get_questions` are the tools that the plugin supplies once it has been added to Claude.